On Claude Models on Google Cloud (Google managed), fast mode for Claude Opus 5.6 launched on December 21, 2026. It gives faster output at premium pricing, and Google Cloud sets those prices. To use it, set `speed: "fast"` on a Messages API request to Claude Opus 5.6:

```json
{
  "speed": "fast"
}
```